An 18% performance gain on a large legal evaluation set appears in Anthropic's guide "Building effective AI agents." The set is proprietary to the company that reported the gain, and the result covers complex tasks. The guide traces the improvement to Claude Sonnet staying consistent over large tasks and documents and following complex instructions accurately, which makes possible agentic workflows that adjust to practice areas and client requirements. The company is Legora, whose whole legal platform runs on Claude.